**Q: Is relocating text from the system prompt to somewhere else really an "edit"? No words change, and users have Claude chats open during release.**

For chats already open, yes. Moving content out of `system` or `tools` changes the bytes those conversations were built on, so the Claude API sees an edit. Have the release keep sending the stored `system` and `tools` bytes to conversations in flight, and send the new bytes to new conversations only.

If your harness cannot do that, each in-flight conversation takes one cold prompt-cache miss. The bigger risk is the preserved-thinking check, which on some models ties each thinking block to the conversation that produced it. Where that check is enforced, the open conversations are rejected until their thinking blocks are dropped.